A district nurse supervisor finds that a chart doesn't show her figures the way she needs, and she wonders who changes such a tool when no programmer is nearby. In the International Rescue Committee's (IRC) Burkina Faso pilot, that person is Banny Attiey, an IRC Measurement Advisor who serves as the local measurement focal point. Health facility teams request changes, and Attiey updates the dashboard, which the IRC built with Claude Enterprise, in natural language. Attiey said that the team was able to make the dashboard "speak" and steer the data presentation in the desired direction without needing any special expertise. In Attiey's words, "it's a step forward in real-time support for decision making."